The non-lawyer gate of the `clearance` skill, part of the ip-legal plugin in Anthropic's claude-for-legal repository, applies when the user's Role is Non-lawyer. Under it, Claude warns that the trademark triage is not legal advice and writes a 1-page brief for the user to take to an attorney. The brief does not replace the memo. The skill's instruction reads: "Deliver the full triage memo alongside the brief. Do not withhold the analysis."